# What a Claude Security job is permitted to do in the cloud

The Claude Security plugin's GitHub Action needs to call models, and its setup for Amazon Bedrock and Microsoft Foundry gives the job a narrowly defined grant for that purpose.

On Bedrock, the job's IAM role receives a single policy. It allows two actions, `bedrock:InvokeModel` and `bedrock:InvokeModelWithResponseStream`, against inference profiles with the `us.` or `global.` prefix and against Claude foundation models:

```json
{
  "Version": "2012-10-17",
  "Statement": [
    {
      "Effect": "Allow",
      "Action": ["bedrock:InvokeModel", "bedrock:InvokeModelWithResponseStream"],
      "Resource": [
        "arn:aws:bedrock:*:*:inference-profile/us.anthropic.claude-*",
        "arn:aws:bedrock:*:*:inference-profile/global.anthropic.claude-*",
        "arn:aws:bedrock:*::foundation-model/anthropic.claude-*",
        "arn:aws:bedrock:::foundation-model/anthropic.claude-*"
      ]
    }
  ]
}
```

On Foundry, the job's Microsoft Entra application receives a custom role, created with `az role definition create`. Its `Actions` list is empty, it has one entry under `DataActions`, and the resource group is its assignable scope:

```json
{
  "Name": "Claude Security plugin scan",
  "Actions": [],
  "DataActions": ["Microsoft.CognitiveServices/accounts/AIServices/providers/action"],
  "AssignableScopes": ["/subscriptions/SUBSCRIPTION_ID/resourceGroups/RESOURCE_GROUP"]
}
```

Although the definition names the resource group, the assignment is made on the Foundry resource alone. The plugin's CI.md warns against the Foundry User role from the cloud providers guide, because that role can also read the resource's API keys.

Choice of resource matters too, as the role can call every model in it. The resource and its project must be in a region that serves Claude, East US 2 being one example, and both name and region deserve a check because the portal can pick its own. Where nothing else relies on the resource's API keys, they should be switched off through `disableLocalAuth`.